**Offboarding checklist: a contractor who tested your Linked billing app**

Use this list when someone on a Linked billing app's **Test users** list leaves the project. Linked billing is a Claude API beta, and a test user is a person allowed to link an organization to the app before it is live.

1. **List what they approved.** Removing the person ends every connection to your app that they approved. If the app is live and a change is under review, one of those connections can belong to a customer's organization.
2. **Warn whoever watches the errors.** New requests that bill the affected organizations typically stop within about 10 seconds and are refused with `user_profile_billing_not_authorized`. A request sent with an ended connection's access token can get `401 authentication_error` instead, so both errors are expected.
3. **Clear pending edits.** On the app's **Settings** tab in the Claude Console, click **Save changes** or **Discard** if anything is unsaved. The Console blocks removal of a saved test user until this is done.
4. **Remove the address.** Take it off the **Test users** list and click **Remove** when the Console asks. That confirmation completes the removal, with no **Save changes** afterward.
5. **Enter the successor correctly.** Ask for the email address of their Claude account and type it exactly. Capitalization makes no difference, but an alias does: `sam+test@example.com` won't match an account registered as `sam@example.com`.

Order matters between steps 3 and 5. A successor's address that was added but not yet saved is an unsaved change, and it has to be saved or discarded before the contractor can be removed.